High effort, selected with `output_config.effort` on Claude API models that expose the parameter, increases thinking and tool-call depth, but a hard task does not automatically benefit from it. One deep-research benchmark illustrates this: published scores at `low`, `medium` and `high` were nearly level, and cost per task climbed with the setting. Whether additional effort still buys accuracy for a given application can be learned only by sweeping the levels on that application's own workload.